Priya runs a small bakery and keeps her books in MYOB. Between deliveries she often has Claude open for other work, and she would like to ask how the shop is doing financially without leaving that chat.

The Claude plugin marketplace has a listing called MYOB that addresses this. Its stated purpose is to "Understand your MYOB business finances with Claude," and it says users can see how their business is performing directly from their conversation. That matches what Priya wants, since the answer about her bakery's performance would arrive in the place where she asked the question.

To get it, she opens the MYOB page at claude.com/marketplace/plugins/myob and selects "Add to Claude," which opens in a new tab. She should also know that the listing carries a note saying the feature is currently in beta.